A gap of 229 input tokens separates older and newer Claude models when the same file-editing tool definition is sent through the Messages API. The additional input comes to 745 tokens on Claude 4.6 and earlier models and rises to 974 tokens on Claude 4.7 and later models. Both figures are counted on top of the request's base tokens, and both belong to one version of the text editor tool, `text_editor_20250728`.